**Q: We added a policy under `HKLM\SOFTWARE\Policies\ClaudeCode` on our Windows machines. Now some Claude Desktop managed settings seem ignored, and on one PC Claude Code won't launch at all. Related?**

Quite possibly both. Claude Desktop v7.37095.0 (2026-11-24) changed how Claude Code on Windows, outside WSL, reads that registry key in third-party (3P) deployments. Like `managed-settings.json`, the key can replace some Desktop managed settings. To usually prevent that, put this entry in each one you have, both the registry key and `managed-settings.json` if you use both:

```json
{
  "parentSettingsBehavior": "merge"
}
```

For the PC that won't launch, validate the JSON stored in `HKLM\SOFTWARE\Policies\ClaudeCode`. Claude Code won't start when that key holds invalid JSON.